A board-game publisher's balance assistant asks Claude to launch thousands of simulated matches through a custom tool. The developer marks a job finished in the database when the simulator exits and assumes that Claude's side now agrees.

On the Claude Messages API, async tools define the state by the conversation alone. A call becomes an async call when its first result, the `tool_result` in the `user` message right after the call, has `status: "running"`. From then on the call counts as running until a final result, meaning a `tool_result` block without that status, is in `messages`.

A simulator that has exited changes nothing until the application adds that block for the call and sends it. The API doesn't report which calls are running, so the application tracks them. The feature works for custom tools that the request defines, on Claude Opus 4.8 and newer models, with the wait tool declared in `tools`.